**Q: I'm new to pypdfium2 and have only seen it used to make pictures of pages. Can it pull the words out of a PDF too?**

It can. Text extraction in pypdfium2 takes two calls per page: `page.get_textpage()` gives you a text page object, and calling `get_text_range()` on that object returns the text. This example comes from the PDF skill's advanced reference in Anthropic's anthropics/skills repository:

```python
import pypdfium2 as pdfium

pdf = pdfium.PdfDocument("document.pdf")
for i, page in enumerate(pdf):
    textpage = page.get_textpage()
    text = textpage.get_text_range()
    print(f"Page {i+1} text length: {len(text)} chars")
```

The loop visits every page of `document.pdf` and prints how many characters of text each one yielded.